**My agent mixes the browser toolset with a custom lookup tool. Which results get `toolset_name`, and can I choose its value?**

Only the browser results get it, and the value is fixed. For the browser use tool (`browser_toolset_20260801`), the Claude API checks the field both ways. A `tool_result` that answers a member call, such as `read_page` or `left_click`, must carry exactly `"toolset_name": "browser"`, whether the call succeeded or failed. Omitting it or sending another value is rejected.

A result for your lookup tool, or for any other call that wasn't a member call, must not have `toolset_name` at all. Either mistake returns `invalid_request_error` before Claude runs. In a shared dispatcher, decide per call: add the field on the browser branch and nowhere else.